Sometimes a tool use should be pre-approved in Claude Code for a single session only, with no entry added to `permissions.allow` in a settings file. A flag covers that case by adding allow rules that last for the one session. A tool approved this way can still be refused, because a deny rule naming it in any settings file continues to block it. The flag is `--allowedTools`.